A visitor browses a garden shop's app without logging in and asks the assistant where last month's order went. The product manager wants to know how that request should be handled.

In Claude Commerce Agents, Anthropic's anthropics/commerce-agents repository, a guest counts as a principal, the caller a session is started for. The session is marked as a guest. When a read needs an account, as order history and saved addresses do, the backend raises an exception. The business's subclass of the executor, the component that returns tool results to the model, turns that exception into "ask the customer to sign in". Once the guest signs in, a new session is started. The example hosts in the repository do not perform real sign-in; they take a demo profile id at session start as a stand-in.